`displayName` is a field of `managedMcpServers` entries that Claude Desktop v20.24353.0 (2027-01-05) added for third-party (3P) deployments. It is the field to change when an administrator wants to rename a connector. Editing `displayName` instead of `name` means that users keep their choices, their sign-ins and their scheduled tasks.